**I wrote a SessionStart hook that prints AGENTS.md so Claude Code would see it. Any harm in leaving it there as a backup?**

Yes, remove it. A `SessionStart` hook that prints the file was a workaround from before Claude Code could read `AGENTS.md` itself, which it does from v2.1.277. Once Claude reads the file directly, the hook puts a second copy of the same instructions into the context.

If you want a fallback for sessions that can't load `AGENTS.md` directly, such as those on older versions, use a `CLAUDE.md` next to it that imports the file:

```markdown
@AGENTS.md
```